**We're a small team and we've built a product on Claude. I assumed that once we sign up as a Claude Marketplace partner, our listing just goes live. Is that how it works?**

No, signing up is an application rather than a listing. The Claude Marketplace features Claude-powered tools for enterprise customers, and a company that wants to offer its solution there starts by registering its interest to join the partner waitlist. After that, Anthropic's team follows up to discuss eligibility and next steps, so whether your product qualifies is covered in that conversation. For context on fit, Anthropic says it is looking for companies building Claude-powered products designed for the security, scale, and compliance needs of enterprise customers.